# Briefing: Contact Center Scopes That Break the Pattern

**Subject:** irregular entries in the granular OAuth scopes reference of the partner-built Zoom plugin for Claude (`partner-built/zoom-plugin/skills/oauth/references/granular-scopes.md` in `anthropics/knowledge-work-plugins`). A granular scope is the OAuth scope string listed for a specific Zoom API endpoint.

**The usual shape.** Across the Zoom Contact Center tables for Inboxes, Logs, Messaging, Notes, Operating Hours and Queues, the file maps endpoints to strings shaped like `contact_center:<action>:<resource>:admin`, with read, write, update, delete or patch as the action. Five entries cannot be guessed from that shape.

1. **No suffix.** Updating a note is listed as `contact_center:update:note`, without `:admin`. Its neighbors keep the suffix: `contact_center:read:note:admin` gets a note, and `contact_center:read:list_notes:admin` lists notes and engagement notes.
2. **A different verb.** Changing a queue's operating hours uses patch instead of update: `contact_center:patch:queue_operating_hours:admin`. Reading them uses `contact_center:read:queue_operating_hours:admin`.
3. **An unusual spelling.** The endpoint that lists the closures' flows appears with `contact_center:read:clousre_hour_flow:admin`. Other closure scopes spell the word `closure`, as in `contact_center:write:closure_hour:admin`, `contact_center:read:list_closure_hours:admin` and `contact_center:read:closure_hour_queue:admin`.
4. **A space.** Assigning queue dispositions is written `contact_center:write:queue disposition:admin`, while unassigning one is `contact_center:delete:queue_disposition:admin`, with an underscore. Listing them uses `contact_center:read:list_dispositions:admin`.
5. **One delete scope for three jobs.** Assigning, listing and unassigning queue supervisors are all shown with `contact_center:delete:queue_supervisor:admin`.

Each string above is reproduced as the reference prints it.